**Checking cross-origin access on the CopilotKit finance assistant server**

To see whether Anthropic's copilot-kit-ag-ui demo server accepts a given origin, send it an `OPTIONS` request carrying an `Origin` header and inspect the response. An echoed `Access-Control-Allow-Origin` header means the origin is permitted, while an origin outside the list receives none. This CORS (cross-origin resource sharing) check, described in the `verify` skill of the claude-quickstarts demo, applies when the server has `ALLOWED_ORIGINS` set.